**I'm new to this. Staff keep uploading files from Google Drive into Claude by hand. Can Claude pull from our tools directly, and can it do things in them?**

Yes, through connectors. A connector links Claude to another system, such as Google Drive, Gmail, Microsoft 365 or Slack. Your CRM can be linked via a custom connector, which is one your IT team or a vendor builds. With a connector on, Claude reads from the system when that is relevant to what a staff member asks. Claude can also take actions in the system, but only if your organization allows them. On Claude Team and Enterprise plans, Owners decide which connectors are available and what each may do. Claude can't reach anything you haven't connected.